**Q: I tried reading text straight off each event from Claude's streaming tool runner in Go. Isn't every event a piece of text?**

Not every one. Events come in variants, so use a type switch on `event.AsAny()`. `anthropic.BetaRawContentBlockDeltaEvent` carries an incremental piece of content, while `anthropic.BetaRawMessageStopEvent` marks the end of a message. For delta events, switch again on `Delta.AsAny()`: `anthropic.BetaTextDelta` has text in `Text`, and `anthropic.BetaInputJSONDelta` has partial JSON in `PartialJSON`.

```go
switch eventVariant := event.AsAny().(type) {
case anthropic.BetaRawContentBlockDeltaEvent:
	switch deltaVariant := eventVariant.Delta.AsAny().(type) {
	case anthropic.BetaTextDelta:
		fmt.Print(deltaVariant.Text)
	case anthropic.BetaInputJSONDelta:
		fmt.Print(deltaVariant.PartialJSON)
	}
case anthropic.BetaRawMessageStopEvent:
	fmt.Println()
}
```

Place this inside the inner loop over events from `runner.AllStreaming(ctx)`, where `runner` is the Go SDK's beta tool runner created with `NewToolRunnerStreaming`.